Fewer output tokens or a smaller model can save enough to pay for a latency change that adds cost in a Claude application. Two results decide whether such a combination is accepted: the measured total per task must not exceed today's, and quality must hold. This is how the `/claude-api latency-optimize` workflow reads its "no extra cost" limit, which governs the per-task total instead of each separate change.